A quality assurance tester is listing every way a teammate's tool for removing Claude spending caps might be refused. The tool currently assumes that any 403 means the organization's Admin API credential is not allowed to touch spend limits, and it prints that message every time.

That assumption is too narrow for the Claude API's Delete Spend Limit endpoint, the beta organization call `DELETE /v1/organizations/spend_limits/{spend_limit_id}`. It can also return the error code `sandbox_egress_restricted`, likewise with HTTP status 403. The code appears as the value of `error.details.error_code` in the response body.

The tester files a request for separate handling. The tool should show the Admin API credential message only for `spend_limits_admin_api_writes_not_enabled`, and report `sandbox_egress_restricted` by name when that value comes back. She adds a third case for the Claude API's general HTTP errors, which any method can return.